"Where can my engineers use Claude, and should finance get the same things?" asks the CTO of a manufacturing business. Tomasz, the admin leading the Claude Enterprise rollout, has to answer. The question belongs to Access, the second of the five rollout decisions. Access settles which surfaces and which connectors each group gets, where a surface means a place in which members use Claude. The answer is given per group, so it depends on those groups already existing. If engineering and finance have not been defined as groups under the earlier Structure & Identity decision, Tomasz does that first. Once they exist, he decides the surfaces and connectors for the engineering group and then for the finance group.